**Which scopes a Zoom app manifest workflow needs**

A developer who exports a manifest from an existing Zoom Marketplace app, validates it and then applies it needs two kinds of OAuth scope. The partner-built Zoom plugin in anthropics/knowledge-work-plugins gives them in its granular scopes reference:

```
Export manifest     marketplace:read:app   or marketplace:read:app:admin
Validate manifest   marketplace:read:app   or marketplace:read:app:admin
Update by manifest  marketplace:write:app  or marketplace:write:app:admin
```

Validation counts as a read, so only the step that changes the app calls for the write scope.